**Briefing: file transfers between Claude Desktop on third-party (3P) and managed MCP servers**

Anthropic announced on December 16, 2026 that Claude Desktop on third-party (3P) can exchange files with managed Model Context Protocol (MCP) servers. Managed MCP servers are the ones listed in `managedMcpServers`, and the feature covers the HTTP servers among them.

**What users can do.** The feature works in two directions. In the outbound direction, a user can have Claude send a session's files to an http server in `managedMcpServers`. In the inbound direction, the user can have Claude save the files that such a server sends back.

**Where it does not work.** SSH sessions and WSL sessions are excluded, both for sending a session's files and for saving returned ones.

**Which version is needed.** File transfers with managed MCP servers are available in Claude Desktop version 19.28495.1 and later.

**What happens by default.** Neither direction is active until it is turned on. Sending and saving are each off by default, and each has its own setting:

| Direction | Default | Setting that turns it on |
|---|---|---|
| Sending a session's files to a server | Off | `mcpFileUploadsEnabled` |
| Saving files a server returns | Off | `mcpFileDownloadsEnabled` |

Running version 19.28495.1 or later therefore makes the feature available but moves no files by itself. An installation of Claude Desktop on 3P that keeps both defaults neither sends session files to its managed http servers nor saves the files they return.